**With PKCE in place, can I drop `redirect_uri` and client credentials from the Claude code exchange?**

Keep both. Exchanging an authorization code in Claude Platform OAuth (beta) means a `POST` to `https://auth.claude.com/v1/oauth/token` with `grant_type` set to `authorization_code`, the `code` that your callback received, the PKCE `code_verifier`, and the same `redirect_uri` that went into the authorization request. Client authentication goes in the body too: `client_id`, `client_assertion_type`, and `client_assertion`, a JWT issued by your identity provider.

```json
{
  "grant_type": "authorization_code",
  "code": "<code>",
  "redirect_uri": "https://app.example.com/callback",
  "code_verifier": "<verifier>",
  "client_id": "<client ID>",
  "client_assertion_type": "urn:ietf:params:oauth:client-assertion-type:jwt-bearer",
  "client_assertion": "<JWT>"
}
```

The body can be JSON or form-encoded, with `Content-Type` set to match. A confidential client can send `client_secret` in place of the two assertion parameters.